**Asking what a Claude Code subagent did**

To find out what a subagent has done, open its transcript and ask a side question from there. Claude Code v2.1.314 and later base the answer on that transcript rather than on the main conversation, and of your earlier side questions, only those asked from the same transcript are visible to later ones. This doesn't extend to agent teams, because a question asked from a teammate's transcript is still answered from the main conversation. The command in both cases is `/btw`.